No Google credential is obtained when a self-hosted Claude Managed Agents server calls your model gateway in the `rawPredict` format of Claude Models on Google Cloud (Google managed). What it sends is the gateway's own credential, configured in `inference.credentials`. Two rules shape the gateway settings. The route in `inference.gateway.url` has to finish with `/{model}:rawPredict`, and colons aren't allowed in the values of `model_map`, which gives the model IDs that the gateway expects. All of this applies with `inference.provider: gateway` and `inference.gateway.format` set to `vertex-raw-predict`.